After the application has queried Wolfram Alpha, Claude still has to see the computed text before it can answer. The Claude Cookbook's Python recipe from April 3, 2024 resends the exchange: the user's prompt, then Claude's earlier content under the assistant role, then the output converted with `str()` under the user role. The follow-up request keeps the tool list and caps output at 2000 tokens. The output is linked to Claude's request by ID in a block of type `tool_result`.

```python
messages = [
    {"role": "user", "content": prompt},
    {"role": "assistant", "content": message.content},
    {"role": "user", "content": [
        {"type": "tool_result", "tool_use_id": tool_use.id, "content": str(tool_result)}
    ]},
]
response = client.messages.create(
    model=MODEL_NAME, max_tokens=2000, tools=tools, messages=messages
)
```